Code that verifies Sign in with Claude (beta) ID tokens by hand should refuse a token signed with an algorithm the app isn't configured for. An ES256 app rejects an RS256 token, for instance, unless an algorithm switch is under way, when ES256 and RS256 both pass. To apply the rule, compare the token header's `alg` with **ID token signing algorithm** on the app's **Settings** tab in the Claude Console.